A tech lead will not merge a security fix unless she knows that it is narrow, adds no new hole and leaves existing behaviour alone. She wants to see how the Claude Security plugin for Claude Code records those judgments.

They sit in the `claims` field of each unit (one entry per finding) in `patches.json`, the fix job's working record. The three claims are `targeted`, `no_new_vulnerability` and `behaviour_unchanged`. Each is written as `{state, evidence}`, and `state` is `CONFIDENT`, `NOT_CONFIDENT` or `UNSURE`:

```json
"claims": {
  "targeted": { "state": "CONFIDENT", "evidence": "one hunk, export.py:88-94, only the query construction moved" },
  "no_new_vulnerability": { "state": "CONFIDENT", "evidence": "the allowlist is the existing EXPORT_TABLES constant; no new input reaches SQL" },
  "behaviour_unchanged": { "state": "CONFIDENT", "evidence": "tests/test_export.py covers all three exportable tables and passes" }
}
```

A unit with status `patch_written` needs all three. Any other unit carries only the claims the verifier stated, so a declined unit may show just one.